**Code review: storing Claude's reply after tools were added (Python, Messages API)**

*Change under review:* a chat application now offers Claude a tool, meaning a function that Claude can ask the application to call. The history code was left as it was. Here `text` is a string that the application extracted from Claude's response:

```python
messages.append({
    "role": "assistant",
    "content": text
})
```

*Comment 1: this drops part of the response.* The line was adequate while every reply consisted of one text block. Once Claude chooses to use a tool, it can send back an assistant message whose `content` list holds multiple blocks, with tool usage information alongside the text. Saving only the extracted string discards the tool use block, which is the record of the call that Claude requested.

*Comment 2: nothing else keeps that record.* Claude stores no conversation history from one API call to the next. The `messages` list that this application maintains is the conversation, so a block missing from the list is also missing from the context of later requests.

*Requested change:* append the complete content of the object returned by `client.messages.create()`, with every block intact.

```python
messages.append({
    "role": "assistant",
    "content": response.content
})
```

With this version, both the text block and the tool use block stay in the history for future calls.

*Comment 3: check the helpers too.* The project builds its history elsewhere through `add_user_message` and `add_assistant_message`, two helper functions that add `"role"` and `"content"` dictionaries to the list. They currently support only a single text block. Both need updating so that they accept multi-block content, tool use blocks included.